Enterprise Frontier Safeguards (EFS) for customer traffic, in beta, doesn't reach ineligible customers through the company that serves them Claude. EFS applies to every request in a workspace that has it on, so those customers' traffic can't share such a workspace. Their requests go through a separate workspace where EFS is off. For example, a company with both eligible and ineligible customers sends the two groups to different workspaces.